`pipeline.extract_fields` is the extraction stage of the Python content moderation pipeline in the Claude Cookbook guide "Content policy enforcement with Claude". It makes one Claude call for each piece of content and returns the typed fields that rules are run against. Since this call grows with the volume of content, it runs on Sonnet. The other Claude stage, compiling the written policy into JSON rules, happens only once per policy change and runs on Opus.